**What the tool search tool is for**

The tool search tool addresses very large tool catalogs in the Claude API. It lets Claude work with thousands of tools by discovering them and loading them on demand. Tool search is a server tool, in the same group as `web_search`, `web_fetch`, and `code_execution`, so it runs on Anthropic's infrastructure and needs no handler code in your application.